**Port-in-use error at sign-in**

A port-in-use error during sign-in to a managed MCP server in Claude Desktop means another process holds the OAuth callback port, the local port on which Claude Desktop receives the sign-in redirect. That port is `53280` by default, as in `http://127.0.0.1:53280/callback`. Free it, then sign in to the server again. In Claude Desktop 20.24353.0 or later, if `53280` is in use or Windows reserves it, Claude Desktop registers its own client with another port, so an authorization server where clients register themselves should allow any port of `127.0.0.1`.